**Q: I keep seeing 429 errors from PayPal during invoice chasing. My guess is that the date range is too wide. Is that plausible?**

A: Your guess matches the documented cause. The invoice-chase skill in Anthropic's small-business plugin says that PayPal's MCP connector rate-limits aggressively when the requested date window is wide, and 429 is the rate limit error it returns. The most common trigger, according to the skill, is querying 14–30 days of transactions in a single call. The fix is to always query with `transaction_status: S`, which returns settled transactions only, and a 7-day window ending today. That combination is the default in the invoice-chase workflow.